Improving a skill in the Claude app can happen in two ways: by editing it by hand, or by chatting with Claude and asking for the change, after which Claude updates the files itself. To see which skills are on hand in the first place, both the built-in ones from Anthropic and custom ones, look for the Customize tab in the left sidebar. The full list appears under Customize > Skills.